**Can I share a Claude skill with an entire team instead of adding people one at a time?**

Yes, if your organization is on Claude Enterprise. Anthropic announced in the Claude changelog on August 13, 2026 that Enterprise organizations can share a skill with a whole group, and it labeled the feature a beta. Two admin steps have to come first: an admin must turn on group sharing for skills, and an admin must allow sharing with the particular group you have in mind. Once both are done, the group can be added to the skill as a single entry. The announcement's example share dialog lists Mila as owner and a group called Store Operations with "Can view" access.